**Q: Am I right that some investment firms let analysts ask data questions in ordinary English and have Claude write the code?**

Yes, according to Anthropic's guide "The AI Investment Firm". It says some firms have built in-house analyst assistants on Claude. Analysts put their questions in plain English, and the assistant writes the Python, builds the charts, and iterates on the analysis. The guide adds that systematic managers pair the assistant with batch pipelines that turn their archives of filings, transcripts, and news into features. Querying an analyst assistant in this way is one of four main use cases that the guide lists for Claude in front-office quantitative research.